After an API key was rotated, a job-posting generator spent the morning logging "bad JSON from model" and resending requests. The real problem was failed authentication, hidden by a catch-all handler around the Claude stream.

The handler existed for a sound reason. With `eager_input_streaming: true` on a tool, the Claude API streams input unvalidated, and the SDKs raise an error for JSON they cannot parse at all. The handler should catch only that parse error. The SDK's typed API errors, such as `RateLimitError` and `AuthenticationError`, are rethrown so that an auth or rate-limit failure is not mistaken for bad JSON. Retries also get a cap. In Python the parse error is `ValueError`:

```python
for attempt in range(3):  # example cap
    try:
        with client.messages.stream(...) as stream:
            message = stream.get_final_message()
        break
    except ValueError:
        if attempt == 2:
            raise
```